**What an expiry time does not promise**

A crossword publisher's editing tool uploads draft puzzle packs for Claude to check. Each upload is set to lapse after one day, and the developer is about to add a help line saying "drafts are erased after 24 hours."

That sentence claims more than the setting provides. In the Claude Platform Files API, `expires_in_seconds` sets when a file expires, and a message that references an expired file fails. Expiry is not a guaranteed-deletion control, however. The Python upload looks like this:

```python
from pathlib import Path

draft = client.files.upload(
    file=Path("puzzle_pack.pdf"),
    expires_in_seconds=86400,
)
```

Before relying on expiry for data handling, the developer should read "File expiration" at `https://platform.claude.com/docs/en/build-with-claude/files.md`. Until then, the help text can accurately say that a draft stops being usable in requests after it expires, without promising erasure at that time.